**Claude's replies in my target language are correct, but I'd love them to sound more natural. What should I change in the prompt?**

Two adjustments help. First, give clear language context. Claude can detect the target language automatically, yet stating the input language and the output language you want makes the results more reliable.

Second, ask for fluency directly. You can prompt Claude to use "idiomatic speech as if it were a native speaker." A system prompt that combines both ideas could read:

```
The user writes in English. Respond in Italian, using idiomatic speech as if you were a native speaker.
```

Putting this in the system prompt keeps both the language and the style request in force throughout the conversation.